Andrés operates an MCP server for many customer companies. Two of them want identical alerts for new P1 incidents, and he fears that the second registration will overwrite the first.

The MCP Events Extension (SEP-3415, 2026-10-05) keeps them apart by design. Both tenants call `events/subscribe` for webhook delivery with the same event type and filter:

```jsonc
"name": "incident.created",
"arguments": { "severity": "P1" }
```

The subscription key, which decides whether two calls refer to the same subscription, is `(principal, delivery.url, name, arguments)`. It includes `principal`, the server's canonical identifier for the authenticated subject, and `delivery.url`, the callback address. Two tenants subscribing to the same `(name, arguments)` therefore get distinct subscriptions. Andrés needs to store and look up subscriptions by all four components, and he needs no extra customer prefix in the event name.